An architect at an energy-analytics company is drawing a data map for a Claude API application. Some data is retained by Anthropic, and some is kept in storage that the company owns. She has labeled every box on the map with the same audit source: the feed that reports Anthropic staff viewing company content.

The company-owned box needs that label removed. Access Transparency is the capability behind those reports, writing an `anthropic_access` activity to the Compliance API Activity Feed for each human view of retained covered content by an Anthropic employee. On Claude Platform (the Claude API), Access Transparency has no record for data in customer-owned storage. An absence of `anthropic_access` events therefore tells her nothing about data kept there. Her map should mark the customer-owned storage as outside Access Transparency.